What is left after a customer shuts Anthropic out of an Enterprise Frontier Safeguards (EFS) S3 bucket? The KMS key remains, along with the bucket itself, its policy and its lifecycle rules. Clearing the retained data is the customer's job, because it stays in place until the customer deletes it. The way to end the access is to read "Stop using your bucket" in Anthropic's documentation first and then delete the CloudFormation stack.